**Am I right that the keyword tool in Seasonal Planner for Etsy only shows search estimates if I'm signed in?**

That's correct. The skill in question is `season-keywords`, one of five in the Seasonal Planner for Etsy plugin on the Claude marketplace. Its job is to find Etsy keywords for a holiday or season that fit a particular product, and it adds estimated searches when you are signed in. Those search figures are estimates. The skill is intended for requests about seasons such as Christmas, Valentine's Day, Mother's Day or Halloween. A seller looking for Halloween keywords that suit one of their products, for instance, would be using `season-keywords`.